**Q: I'm new to this. We have loads of customer feedback to run through Claude, and nobody needs results instantly. Do I have to build my own queue to stay under rate limits?**

Anthropic built the Message Batches API for that situation. It targets developers who process vast amounts of data where real-time responses aren't necessary, and Anthropic's October 8, 2024 announcement named analyzing customer feedback and translating languages as examples. Instead of managing a complex queuing system or worrying about rate limits, you submit your queries as a batch and Anthropic handles the processing. At launch, a batch could hold up to 10,000 queries, was processed within 24 hours, and cost 50% less than standard API calls.